Dana maintains a set of data-cleaning scripts for a research lab. This afternoon's chores are small: tidy the formatting, make a few repetitive edits, and ask what one function returns. She wants quick turnarounds from Claude Code. Haiku is the model for this kind of work. In Claude Code, Haiku is best for quick questions, formatting, mechanical edits, and rapid iteration, the cases where speed wins. Typing `/model` in her session lets her pick it without starting over.

Haiku is a poor match for a large job. Handing it something like a 12-file refactor is likely to end in a re-do. When Dana's work grows, she should use `/model` to switch to Opus for large-scale refactors or complex debugging, or to Sonnet, the recommended default, for everyday feature work and bug fixes.